**Our QA lead hoped to run $200 of traffic through her linked organization this month. The Linked billing app isn't published yet. Possible?**

Not while the app is unpublished. Each customer of a Linked billing app (Claude Platform OAuth, in beta) has a spend cap for the app, which limits what you can bill that customer each month. The approval page labels it a monthly spend limit. While the app is in testing, in review, or not approved, the cap is required, and the amount field starts at $50 USD. That figure is also the largest cap anyone can set, so she can keep $50 USD or pick a lower amount. Testing uses real money, charged to the test user's organization. The $50 USD ceiling lifts when the app is live.